A brand manager at a small beverage company already works in Claude and wants trademark information available there, so that checking a new drink name doesn't mean switching to a separate system. She asks whether a trademark data provider offers something she can add.

The Claude marketplace on claude.com lists a plugin called Clarivate IPOne CompuMark Trademarks. Its tagline reads "Trusted Trademark Intelligence from Clarivate CompuMark." The listing describes a trademark server that helps teams search, review, and validate trademarks across global trademark registers, which is the kind of checking she has in mind.

To get it, she opens https://claude.com/marketplace/plugins/clarivate-compumark and selects the "Add to Claude" link, which opens in a new tab.